**Meeting notes: latency dashboards for four Claude services**

*Purpose: agree on the wait that each service built on the Claude API should report.*

**1. Museum voice guide.** Tomás proposed stopping the timer at Claude's first action of any kind. Mei objected that a turn often opens with a tool call to look up an exhibit, and a tool call isn't speech, so the visitor is still hearing nothing. Agreed: a voice turn is timed to the first text.

**2. Help-center chat.** The team wanted time to first output (TTFT), the delay until the first text or tool call appears. That metric fits best when someone watches the reply stream in. This widget doesn't stream yet and shows the reply all at once, so first-output timing would mean little for now. Agreed: revisit after streaming ships.

**3. Listing classifier.** Another program calls it and gives up at a fixed deadline. Agreed: report the whole call at a high percentile and compare it with the deadline. Discussion followed on which percentile. p50 is the middle request, with half faster and half slower, p90 covers the slowest 1 in 10, and p99 the slowest 1 in 100. The test set holds about 40 tasks. Mei noted that p99 takes many tasks to measure reliably and that at this size it gives only a hint. Action: Tomás to enlarge the test set, and to flag p99 as tentative until then.

**4. Morning catalog refresh.** It must be complete before stores open. Agreed: report the wall-clock time of the entire job, run at the concurrency that production uses.